**Which updates make a Bundle learn a repository's new name?**

A Claude Tag Bundle records a repository's name when the list containing it changes, with exceptions. Resubmitting an identical list records nothing. Removal-only requests also record nothing for organizations that keep data outside the US, and for those that use, might use, or couldn't be checked for a customer-managed encryption key (CMEK). The recorded value matters because it affects whether a former name is accepted later. The Claude Tag API, a beta for Claude Enterprise organizations only, calls this value the stored name.